An astronomy Q&A app keeps a lookup table that gives the model a fixed reasoning allowance per question type: small for "what is a comet," large for orbit calculations. The table goes stale whenever users ask something new, and the developer is moving the app to Claude Haiku 5.5.

Claude Haiku 5.5 takes over that decision through adaptive thinking, in which the model chooses how much to think. The developer steers the choice with the effort parameter, whose default on the Claude API is `medium`. Requests that leave effort unset run at that default.

The old table reflects a different mode. Setting `budget_tokens` manually is extended thinking, which belongs to earlier models. For Claude Haiku 5.5 the table can be retired, and effort becomes the control for thinking depth. Thinking effort is also one of the factors that affect actual latency.